**Q: Where on disk does the ip-legal plugin put my matter files, and what's in each folder? I like knowing what I'm looking at before I start.**

The ip-legal plugin from Anthropic's claude-for-legal repository keeps all matter data under `~/.claude/plugins/config/claude-for-legal/ip-legal/`. The practice profile sits there as `CLAUDE.md`, and each matter gets a folder at `matters/<slug>/`, where the slug is the matter's short name. Inside that folder, `matter.md` records the client, counterparty, matter type, key facts and overrides. `history.md` is a dated log of events, decisions, drafts and reviews, and `notes.md` holds free-form working notes. An optional `outputs/` subfolder stores skill outputs for that matter.